# One setup session, step by step: preparing a workspace on Claude Platform on AWS

Priya administers Claude Platform on AWS for her company and has a new workspace to prepare.

She begins on the Claude Platform on AWS page in the AWS Console, selects **Admin**, and clicks **Sign in**. The AWS Console hands her a JWT and forwards her to `platform.claude.com`. This is her first visit, so the platform creates her Claude Console user just-in-time. **Account managed by AWS** appears at the sidebar's bottom-left, and the Console shows her Claude Platform on AWS organization.

Her first task is an AWS KMS key. On the Data retention page (`platform.claude.com/data-controls/retention`), she sets the top dropdown to **Organization**, which reveals the **Encryption keys** section, and registers the key, an action reserved for Admin. She then changes the dropdown to the new workspace and selects the key under **Encryption key** to attach it.

Spending comes next. On **Spend limits**, her Admin role lets her set a monthly limit for the workspace and another for the organization. She tells the finance team that AWS Marketplace handles invoicing, that AWS Cost Explorer will show an aggregated Claude Consumption Unit (CCU) line item, and that the split by model and workspace is on the Claude Console **Cost** page.

Two requests send her back to AWS. The application needs an API key, and keys are managed in the AWS Console under **Claude Platform on AWS → API keys** because the Claude Console page for them isn't available. A colleague needs access, which AWS IAM controls in place of a **Members** page. When that colleague asks where to see Claude Code activity, Priya points to **Usage**, as there is no **Claude Code** page.